Good prompts paired with a scoring method nobody believes call for keeping the prompts and building new grading. A set that earns no confidence at all still has some use for testing a Claude-powered app, though only as one of several places to draw inputs from. Full carry-over, grading included, needs two approvals: the audit of cases, runner and grader, and the owner's own trust. These are the three ways `/claude-api build-eval` handles an eval that already exists.